Claude Fable 5.2, Claude Opus 5.6, Claude Sonnet 5.6 and Claude Haiku 5.5 share a 1M-token context window and a 128K max output on the synchronous Messages API. Base input / output prices per million tokens and comparative latency set them apart. Fable 5.2 is $8 / $40 and Moderate, Opus 5.6 is $4 / $20 and Moderate, Sonnet 5.6 is $2 / $10 and Fast, and Haiku 5.5 is from $0.10 / $0.50 and Fastest. Real latency varies with prompt length, output length and thinking effort.